A graduate student named Oskar uses Claude Code to run data-cleaning scripts for his thesis. He has heard that Claude Code can fence in the shell commands it runs, and he has been searching menus for where to switch that on.

The entry point is a slash command typed inside a Claude Code session:

```
/sandbox
```

It opens the sandbox panel, and there Oskar picks a mode for the sandboxed Bash tool, the built-in feature that restricts filesystem and network access for Bash, PowerShell, and Monitor tool commands. If his aim is fewer permission prompts on his own machine outside auto mode, auto-allow mode is the one to start with. The sandboxed Bash tool is unavailable on native Windows, where he would need WSL2, a container, or a VM.